**Jobs 12 and 13 are both running as async calls. When output comes in, how should I deliver it so the two don't get confused?**

With async tools on the Claude API, output travels in late results, and the first running result (the `"status": "running"` reply) stays short. A late result is a `tool_result` that reuses the earlier call's `tool_use_id`. When several calls are in progress, repeat the work's ID inside each late result's `content`:

```json
{
  "type": "tool_result",
  "tool_use_id": "toolu_01",
  "content": "Job 12: 227 passed, 1 failed: test_login"
}
```

On models that support async tools, the repeated ID can help Claude tell which call the output belongs to. This example is a final result, which doesn't need a `status`.